A veterinary clinic's appointment-reminder agent reads two model names from environment variables: one model does the work, and a stronger one is asked for a plan partway through. A deploy changed only the first variable, and requests began to fail with a 400.

On the Messages API, this arrangement is the advisor tool (type `advisor_20260301`, in beta with the header `advisor-tool-2026-03-01`). The top-level `model` field names the executor, which carries out the task. The `model` field inside the tool definition names the advisor, which gives guidance. These two must form a supported pair. Any other combination gets a `400 invalid_request_error` that names the pair, so the error itself shows which two models clashed. The developer should look up the new executor's list of supported advisors before sending requests, and update both variables together when the old advisor is not on it.